**Q: How does a self-hosted Claude Managed Agents server notice a bad API credential, and can I tune how often it looks?**

When the Claude API is the inference provider (the service that answers the server's model calls), the server checks with the Claude API that its credential for model calls is valid. The first check happens at startup, and it repeats every 60 seconds. Change `health.check_interval` to use a different interval.

These checks run no inference. They also carry none of the three ID headers that model calls to the Claude API can carry: `anthropic-managed-agents-session-id`, `anthropic-managed-agents-agent-id`, and `anthropic-managed-agents-environment-id`.